CMEK is the short name for a customer-managed key on Claude Platform. Anthropic uses the key to encrypt your data, and you hold it in a key management service of your own. Three services are supported: AWS KMS, Google Cloud KMS and Azure Key Vault. Holding the key lets you cut off decryption. After you disable it, Anthropic loses the ability to decrypt the data it protects within about an hour.